# How to share a Claude Code plugin through a repository

Claude Code gives a team two ways to distribute a plugin with a repository. You can list it under `enabledPlugins` in `.claude/settings.json`, or you can place the plugin directory, including its `.claude-plugin/plugin.json` manifest, under `.claude/skills/`. A project's `.claude/plugins/` directory is never scanned, so a plugin copied there has no effect.

**1. Declare or place the plugin.** For a marketplace plugin, the key has the form `<name>@<marketplace>`:

```json
{
  "enabledPlugins": {
    "deploy-tools@acme-plugins": true
  }
}
```

Write the entry name from the marketplace's `marketplace.json`, which is the install and enable key. The `name` in the plugin's own manifest can be different. That second name sets the namespace for the plugin's components and is the one compared in name conflicts.

**2. Have each collaborator trust the folder.** A project-scope plugin reaches everyone who clones the repository, so Claude Code applies the same trust check that governs project allow rules in `.claude/settings.json`. Each person accepts the workspace trust dialog for that folder. A trusted parent folder doesn't satisfy the check, and neither does running with `-p`.

**3. Launch from the right directory.** For plugins, Claude Code reads only the `.claude/skills/` of the session's primary working directory. Plain skills and commands are found in parent directories, but plugins are not. Start at the repository root, or use `/cd` to move the session there on v2.1.246 or later.

**4. Account for cloud sessions.** If the repository names marketplaces under `extraKnownMarketplaces`, the setting that declares which marketplaces should exist, an Anthropic-hosted cloud session won't add them. Adding them depends on the workspace trust dialog, and that session doesn't show it.